# Help desk notes: what users can expect from Claude for M365 on a company cloud connection

These notes cover Claude for Excel, PowerPoint, Word and Outlook when they connect through Amazon Bedrock, Google Cloud Vertex AI, Microsoft Foundry or an LLM gateway rather than a Claude account sign-in.

**"I can't find the connector directory."** There isn't one on a third-party platform. Connectors there are remote MCP servers that the admin configures, and users have no way to add their own. People who have used a Claude account may have seen connectors such as S&P and FactSet. On a third-party path, send connector requests to the admin.

**"Can I upload my own skill?"** Yes. Three kinds of skills work: the built-in ones, those the admin provides, and those users upload.

**"I attached a file. Can Claude use it when it runs code?"** Uploading files works, but code execution has no access to uploaded files on a third-party platform.

**"Dictation is gone."** Dictation is available with a Claude account and isn't offered on third-party platforms.

**"Claude won't work across Excel and PowerPoint together."** Working across apps is another Claude account feature that third-party platforms don't support.

**"My slide icons are made of shapes."** Icon search in PowerPoint is unavailable on these paths, so Claude builds icons from shapes in its place.

**Escalation.** When a team depends on a feature that its path lacks, refer the team to its Claude admin to discuss which sign-in path fits the organization.